Members of a climbing gym message a chat assistant with questions that range from "are you open Sunday?" to requests for a twelve-week training plan. The developer runs it on Claude Mythos 5.2 at `high` effort and expected only the training plans to involve reasoning. The logs show thinking before nearly everything.

Adaptive thinking is the feature that lets Claude determine how much reasoning a request needs. Two things push the amount up: a higher effort level and a more complex query. An easier query can get a direct answer, but how often that happens varies by model. Claude Mythos 5.2 and Claude Fable 5.2 think before almost every reply at `high` effort and above, so the logs match expected behavior for this model and setting. An assumption about skipped thinking that held on one model shouldn't be carried over to another.